Leaving the read loop at the right moment takes one branch in a Claude Managed Agents (beta) stream handler. After sending a user message inside the open stream, the application checks each event's type, and in the Anthropic Python SDK `match event.type:` is a convenient way to do it. The branch that runs `break` is the one for a finished agent, and its event type is `session.status_idle`.

```python
with client.beta.sessions.events.stream(session.id) as stream:
    client.beta.sessions.events.send(
        session.id,
        events=[
            {"type": "user.message", "content": [{"type": "text", "text": "Write a hello-world script and run it"}]},
        ],
    )
    for event in stream:
        match event.type:
            case "session.status_idle":
                break
```